**When the content already lives in a team wiki**

An engineering manager, Wei, has to present a project review. The background sits in Confluence, the planning notes are in Notion, and a few documents are in Google Drive. His workaround is to copy each page into a scratch file and paste from there into slides.

Claude for PowerPoint can reach that context through connectors. A connector is an integration with a tool such as Google Drive, Notion or Confluence, and it lets Claude read from and write to that platform directly. Wei does not need the scratch file. With those tools connected, he asks Claude in the PowerPoint add-in to draw on them for his review slides. Any connectors that he has set up in Claude.ai carry over to the add-in.